A trade show opens on Monday, and a developer at an elevator-maintenance firm hopes that submitting a form on Friday will unlock new terms for the vendor's Claude-based dispatch assistant in time for a demo.

An application from a vendor's link, for zero data retention or Enterprise Frontier Safeguards (EFS, in beta), isn't approved on submission. Anthropic reviews each one, and the review can take several weeks. The application is meant for established organizations that Anthropic can verify from public records.

One case is shorter. If Anthropic has already approved the company, there is no new application: the developer opens the vendor's link, links the organization in the Verification Portal (Anthropic's site for applying to programs), and moves on to finishing setup. Checking for an earlier approval is the first thing to do.